# Layered encryption in customer-owned storage on Claude Platform

When a Claude Platform workspace combines customer-owned storage (a bucket the organization owns) with a customer-managed key (CMEK), two keys are involved, and they come from different steps. The bucket's key is made together with the bucket and its roles, and its job is to encrypt the bucket. The customer-managed key is made in the organization's key management service, encrypts the data, and is the one an admin attaches to the workspace. These must be two distinct keys; reusing one for both jobs is ruled out.

Following each data type into the bucket shows how the layers differ.

**Sealed Safety Data** passes through two stages. Before the write, Anthropic encrypts the content under the customer-managed key. After that, the storage service encrypts the stored object a second time under the bucket's key. Because the inner layer depends on the customer-managed key, Anthropic cannot decrypt this content once that key stops working, whatever state the bucket's key is in.

**Transcripts and Safety Cases** pass through one stage. The bucket's key encrypts them, and the customer-managed key plays no part. It would therefore be wrong to describe the whole bucket as covered by the customer-managed key.

The choice of storage also fixes the setup order. An organization planning on customer-owned storage connects a storage destination under **Storage destinations** first and attaches the key afterward. A workspace that uses Enterprise Frontier Safeguards (EFS), which is in beta, follows the EFS setup steps. Under Anthropic-managed storage, selecting the key and saving it completes the setup.